`IZoomVideoSDK`, the singleton entry point of the Zoom Video SDK for Windows, hands out a helper object for each feature area. `getVideoHelper()` covers camera and video control, `getAudioHelper()` covers mic and speaker control, and `getShareHelper()` covers screen sharing. `getChatHelper()` is for chat messaging, `getUserHelper()` for user management and `getRecordingHelper()` for cloud recording. `getCmdChannel()` returns an `IZoomVideoSDKCmdChannel*` used for custom signaling. The list comes from the Zoom plugin's Windows API reference.

```cpp
IZoomVideoSDKVideoHelper* video = sdk->getVideoHelper();
IZoomVideoSDKAudioHelper* audio = sdk->getAudioHelper();
IZoomVideoSDKShareHelper* share = sdk->getShareHelper();
IZoomVideoSDKCmdChannel* cmd = sdk->getCmdChannel();
```